**`ClaudeSDKClient` as an async context manager (Python Agent SDK)**

`ClaudeSDKClient`, a class in the Python Agent SDK package `claude-agent-sdk`, supports Python's `async with` statement. Used that way, it manages the connection to Claude automatically. Inside the block, `await client.query(...)` sends a request and `client.receive_response()` yields the messages that come back. The whole thing belongs in an `async def main()` function started by `asyncio.run(main())`.

```python
import asyncio
from claude_agent_sdk import ClaudeSDKClient


async def main():
    async with ClaudeSDKClient() as client:
        await client.query("Hello Claude")
        async for message in client.receive_response():
            print(message)


asyncio.run(main())
```